The Claude Security plugin's continue-scan recipe, for resuming a stopped scan in Claude Code, handles a scan that originally ran a `cd` into its `scanRoot` when the working folder now lies above that root. Claude runs the `cd` again, as a Bash call of its own before the git commit check, and runs the `cd` back before any later stop. The exception is a `.claude/workflows` or `.claude/output-styles` entry, or a `.claude` that is a link, now standing in that root or a folder between. Claude then names it, says the command can go on only once it is gone, and stops.